The `description` field of a Claude API tool definition is the text that Claude uses to decide when to use the tool. It should therefore be detailed, and it should be prescriptive about when to call the tool in addition to stating what the tool does. A sentence such as "Call this when the user asks about current prices or recent events" names the situations in which the tool applies.